**Seeing the hosts a Claude Tag Bundle allows or blocks**

When someone needs to review which hosts a Claude Tag Bundle currently allows and which it blocks, a single GET request to the Bundle's `domains` collection gives the answer. The most recently created entries appear at the top, because the list is sorted newest first by the `created_at` field. In the beta organization part of the Claude API, this operation is called List Bundle Domains:

```
GET /v1/organizations/claude_tag/bundles/{bundle_id}/domains
```